"Your data and models stay secure and isolated in your own account" is the assurance given by a supply chain listing on the Claude Marketplace. Connecting that integration involves a redirect to the provider, where the user signs in and authorizes access. A free account or a paid one meets the requirement. The provider, and the name of the listing, is Optilogic.